The `daily-production-report` skill in Anthropic's Claude for Manufacturing plugin serves as step 2 of Chain 4, "Breakdown to next report", coming after `breakdown-diagnosis`. In Step 7 of the skill, Claude folds the downtime record from the diagnosis into the downtime log and the exceptions with no transformation. The record's shape is set by the contract file `../../shared/contracts/downtime-record.md`.